The /alts-brief skill, part of Anthropic's Claude for Financial Advisors plugin, fixes the order of its alternative-investments brief: the Executive Summary first, then the position table, then the flags. Flags are the items that need the advisor's attention, such as cash needed for capital calls or stale as-of data. They cite rows in the position table, which is why the table belongs above them. The skill also tells Claude to give the flags their own heading so an advisor short on time can go straight to it.